**Choosing mTLS variables for Claude Code's OTLP exporter**

Claude Code can export telemetry to an OpenTelemetry collector over OTLP, the OpenTelemetry protocol. When the collector requires mutual TLS (mTLS), Claude Code presents a client certificate, and it may also need to trust the certificate authority (CA) behind the collector. Two questions determine which environment variables to set.

**1. Does the session export to the Enterprise Admin Console's collector?**

If so, use the HTTP set below, no matter which protocol was picked in the console. Claude Code ignores the gRPC set for that collector, `OTEL_EXPORTER_OTLP_CERTIFICATE` included. A private CA on that collector is trusted through `NODE_EXTRA_CA_CERTS`.

**2. Otherwise, which protocol does the signal use?**

Look at `OTEL_EXPORTER_OTLP_PROTOCOL`, or at the per-signal override, such as `OTEL_EXPORTER_OTLP_METRICS_PROTOCOL`, if one is set. That value selects the row, and the rule is the same for metrics, logs, and traces (beta).

| Protocol | Client certificate and key | Collector's CA |
| - | - | - |
| `http/protobuf` or `http/json` | `CLAUDE_CODE_CLIENT_CERT`, `CLAUDE_CODE_CLIENT_KEY`, optionally `CLAUDE_CODE_CLIENT_KEY_PASSPHRASE` | `NODE_EXTRA_CA_CERTS` |
| `grpc` | `OTEL_EXPORTER_OTLP_CLIENT_CERTIFICATE`, `OTEL_EXPORTER_OTLP_CLIENT_KEY` | `OTEL_EXPORTER_OTLP_CERTIFICATE` |

**Different certificates per signal**

The gRPC variables have per-signal variants, for example `OTEL_EXPORTER_OTLP_METRICS_CLIENT_KEY`. Use them when one signal should authenticate with a different certificate than the others. Because they belong to the gRPC set, they have no effect on sessions that export to the Enterprise Admin Console's collector.